The J.P. Morgan Asset Management (55ip) connector, according to its Claude marketplace listing, can be used to compare different tax-budget scenarios. The advisor reviews multiple potential scenarios to understand how different estimated realized capital-gain levels could affect a proposed portfolio transition, meaning a move of the client's holdings into a new investment strategy. The gain levels are estimates and the scenarios are potential ones. Use is restricted to existing 55ip clients.